# Commit message: read the renamed Claude Enterprise fields

**fix(directory-export): support API version `2026-10-21` responses**

The export of RBAC (role-based access control) groups and analytics for our Claude Enterprise organization began writing blank columns after the SDK upgrade. Newer Claude SDK and `ant` CLI releases send API version `2026-10-21` by default. On that version several responses omit old fields, and the API returns no error about it. Our Python code read the parsed JSON with `.get()`, which turned each missing field into `None`.

```diff
- roles = group.get("roles")
+ roles = group["role_ids"]
- label = role.get("name")
+ label = role["display_name"]
- owner_group = member.get("group_id")
+ owner_group = member["rbac_group_id"]
- email = row["actor"].get("email")
+ email = row["actor"]["email_address"]
- items = activity.get("summaries")
+ items = activity["data"]
```

Where each change applies:

- `role_ids` replaces `roles` when an RBAC group is created, listed, retrieved or updated.
- `display_name` replaces `name` when RBAC roles are listed or retrieved.
- `rbac_group_id` replaces `group_id` when group members are listed, added or removed.
- `actor.email_address` replaces `actor.email` in the Claude Enterprise Analytics per-user usage and cost reports.
- `data` replaces `summaries` in the Claude Enterprise Analytics activity summaries.

The new lines index directly so that an absent field raises `KeyError` rather than passing through as an empty value.

Not touched: the same version also removes old fields from rate limit and API key responses. This exporter calls neither, but the capacity scripts do and need their own patch.